**Should I wrap the Linked billing refresh call in a retry helper?**

*We put exponential-backoff retries on every outbound HTTP call. Same for the Claude customer token refresh, right?*

Not for this one. In Linked billing, which belongs to the Claude Platform OAuth beta, each refresh replaces the refresh token you sent, and a replaced token that arrives again after 30 seconds ends the customer's link. Anthropic's Python sample therefore adds no automatic retries. It uses `httpx2`, which comes with the Anthropic SDK, and sets explicit timeouts:

```python
import httpx2

TOKEN_URL = "https://auth.claude.com/v1/oauth/token"
response = httpx2.post(TOKEN_URL, json=request, timeout=httpx2.Timeout(10, connect=2))
```

`request` is the refresh body. The call allows 2 seconds to connect and 10 seconds for an answer. The sample's single second attempt after a lost answer is hand-written and has its own deadline.